**Missing advisor video after a waiting-room transfer**

"Transfer works, but customer remote video never appears" is a pitfall in the Zoom plugin's Video SDK web troubleshooting guide. It concerns custom flows that move a customer from a waiting room into a main session with an advisor. The customer arrives but does not see the advisor's video. The guide names three likely causes: the advisor is not publishing video, so `bVideoOn` is false; event listeners race during the waiting-to-main rejoin; or the app attempts to attach video too early, while the stream is becoming ready.